**Three operating points for one model**

An agent built on Claude Opus 5.5 can be sped up by lowering its effort level, or by keeping the effort and making the agent aware of time. Time awareness here means two prompt changes used together: a sentence saying that time matters, and a clock in the form `[elapsed 252s]` appended before every request. Anthropic measured a single agent on the Claude API in three configurations: `medium` effort (the default), `medium` with the changes, and `low`.

The benchmarks were DRACO (100 deep-research tasks, rubric-scored from 0 to 100), Humanity's Last Exam (HLE, expert-written questions with exact answers), and an internal set of research-level physics problems.

| Comparison | DRACO | HLE | Physics set |
| --- | --- | --- | --- |
| Points lost at `low`, against `medium` | 13.3 | 3.4 | 14.0 |
| Time saved at `low` on the typical task | 84% | 30% | 47% |
| Points by which `medium` with the changes beat `low` | 9.2 | 2.5 | 11.0 |

Dropping to `low` was the stronger lever in both directions: it saved more time and more cost than the sentence and clock, and it gave up more score. The time-aware `medium` agent occupied the middle position. Its score advantage over `low` came at the price of a typical task lasting 1.2 to 3.2 times as long.

DRACO shows the ordering clearly. Against plain `medium`, the changes reduced typical-task time by 47% and cost by 60%, and took average cost from $1.13 USD to $0.44 USD per task, for 4.1 points of score (95% interval 2.9 to 5.2 lower). Lowering effort removed 84% of the time but cost 13.3 points, roughly three times as many.